**Is an environment like a shared VM with snapshots?**

*That's my mental model for Claude Managed Agents: sessions log into one machine, and I can look up older revisions of it.*

Both halves need adjusting. An environment is a configuration, and every session that references it receives its own sandbox instance, a fresh Linux container. Sessions do not share filesystem state, so a file written in one session isn't visible in another, even under the same environment ID.

There are no revisions to look up, because environments are not versioned. If you update one frequently, keep your own record of the changes; that record is how you can tell which configuration a given session used. Managed Agents is in beta, enabled with the `managed-agents-2026-04-01` header.